An emit-only event type in the MCP Events Extension has no check function that could query the upstream, yet clients can still call `events/poll` on it. The events that they receive come from memory: the server SDK keeps recent emitted events separately per event type, limited by age, by number or by both limits together. SEP-3415 (created 2026-10-05) calls this store a ring buffer, and its non-normative guidance says that SDKs SHOULD supply one.